**Handling response objects correctly in `anthropic` Python SDK 1.x: three rules**

Upgrading from 0.x changes what code must do with the objects that the SDK hands back.

**Rule 1: identify streams by the right class.** A utility that branches on `isinstance(x, anthropic.Stream)` or `AsyncStream` now gets `False` for anything from `client.messages.stream()`. The old compatibility shim and its `DeprecationWarning` were removed. Test against `anthropic.lib.streaming.MessageStream` or `AsyncMessageStream`, and reserve `Stream` for raw streams made by `create(stream=True)`.

**Rule 2: read the stop reason before the parsed result.** When streaming structured output (a reply parsed into a Pydantic class, here `Recipe`), collect the final message and confirm that it ended with `"end_turn"`. Otherwise no structured output exists.

```python
with client.messages.stream(..., output_format=Recipe) as stream:
    message = stream.get_final_message()
if message.stop_reason != "end_turn":
    raise RuntimeError(f"No structured output: {message.stop_reason}")
recipe = message.parsed_output
```

**Rule 3: keep all content blocks under compaction.** The beta tool runner enables server-side compaction with a beta name and a context-management edit, whose trigger `value` may not be lower than the API minimum of 50,000:

```python
runner = client.beta.messages.tool_runner(
    ...,
    betas=["compact-2026-01-12"],
    context_management={"edits": [{"type": "compact_20260112", "trigger": {"type": "input_tokens", "value": 80_000}}]},
)
```

Responses can then include compaction blocks. If a surrounding loop assembles `messages` itself, it must append `message.content` in full so that those blocks stay in the history.